**Q: I've been using Codex and have a pile of config there. Do I have to rebuild it all by hand in Claude Code?**

No. Run `claude import [source]`, which opens an interactive Claude Code session and runs the `/import` command to bring over configuration from other coding agents. It takes the same `--dry-run` and `--yes` options that `/import` does:

```bash
claude import codex --dry-run
```

Check your setup first, because the command needs Claude Code v2.1.213 or later. It isn't offered on Amazon Bedrock, Google Cloud's Agent Platform, Microsoft Foundry, or Claude Platform on AWS, and it's also unavailable if you've turned off feature-flag fetching.